# Glossary for verifying the Access Transparency transparency log

The transparency log (beta) is a signed, append-only record of an organization's Access Transparency events, read through the Compliance API. These terms describe what a verifier holds and what it receives.

**Anchor.** A value the customer holds independently of the API. Verification runs on the customer's infrastructure, and API responses stay untrusted until they verify against two anchors: the derived origin and the saved checkpoint.

**Origin.** The string `axt.anthropic.com/<your organization UUID>`, derived by the customer from the organization UUID.

**Published key fingerprints.** Anthropic's table of log signing keys. It supplies each key's dates and determines which keys are required, regardless of what the API's key set contains.

**Verifier key set.** The keys served by the API. A served key is kept only when the verifier supports its algorithm and finds its fingerprint in the published table. The verifier computes that fingerprint itself, as the SHA-256 of the base64-decoded `public_key`.

**Saved checkpoint.** The signed statement of the log's contents that the previous run verified and stored. A run finishes by saving it along with a record of each verified event. Together they serve as evidence and as the next run's starting point. One valid signature suffices for a saved checkpoint, provided it comes from a key that was signing when the checkpoint was saved.

**Pre-log history.** Events the Activity Feed served without a leaf index on the first run. Afterward, an event may never lose its index, and during enrollment no event may newly show up without one.

**State file.** The `--state` file of `axt-verify`, Anthropic's open-source verifier. An earlier release must not be given one that a newer release saved, because it would fail every event that was waiting for a checkpoint. A copy taken before the newer release's first run is the file to give it.